**How do I install Claude Cowork?**

There are three steps. First, install the Claude desktop app. Second, sign in. Third, switch into Claude Cowork mode from within the desktop app.

The sign-in step carries one condition. If your account is on a Team or Enterprise plan, your admin may need to enable Claude Cowork for your organization, and Anthropic points to its Claude Cowork IT admin guide for that. Anthropic's Claude Cowork product guide describes getting Claude Cowork running as a one-time setup.